When a Go loop over Claude Managed Agents session events ends, the program still has to learn whether the stream failed. That check is a call to `stream.Err()` placed after the loop. Inside the loop, events are handled one at a time by advancing with `stream.Next()` and reading with `stream.Current()`. The example uses the Go SDK's beta session API.

```go
stream := client.Beta.Sessions.Events.StreamEvents(ctx, session.ID, anthropic.BetaSessionEventStreamParams{})
defer stream.Close()

for stream.Next() {
    current := stream.Current()
    _ = current // handle the event here
}
if err := stream.Err(); err != nil {
    panic(err)
}
```